**How do I know which customer's token a sandbox should get?**

*My plan: each agent sandbox calls my back end with a customer ID and gets that customer's Linked billing access token back.*

Change that design, because it trusts a value that the sandbox supplies. For Linked billing (Claude Platform OAuth, in beta), your back end should work out the customer from the sandbox's own identity, for example its pod identity. A customer ID, or anything else the sandbox sends, must never decide it.

Once you have resolved the customer that way, deliver that customer's OAuth access token, the credential that bills only them, and no other. A sandbox should never receive a token belonging to a customer it doesn't serve.